**When Claude needs a Google call that the credential block refuses**

Sometimes Claude needs a Google Cloud call that Claude Tag refuses and that can't simply be resent in an allowed form. Start by reviewing what the identity's IAM permissions grant, since the refusal is an extra safeguard layered over IAM and never a substitute for it. Then remove the identity with **Remove** in its **Cloud roles** row and connect it anew. The reconnection is necessary because the choice is made at connection time, through the **Block requests that mint new credentials** checkbox, which must now be left cleared.